**Drafting urgent replies with Claude**

Claude can write replies to urgent emails after it has triaged a connected inbox. Each draft is based on the email thread and on relevant documents, and the user then copies the draft into their inbox. The request should name the emails to answer and say what each response should accomplish. One example: "Reply to Legal (confirm vendor agreement will be signed and returned by Tuesday 3 PM)."